Frontend Design, a Claude marketplace plugin, has a listing that names four areas among its key design areas. The first is thoughtful typography with unexpected font pairings. The second is orchestrated motion and scroll-triggered interactions. Spatial composition comes third, using asymmetry and grid-breaking elements. The fourth is visual depth, which the listing says is achieved through gradients, textures, and layered effects.